**Q: How do I know when to stop sending the token back with Resumable Messages?**

Look at `stop_details`. Resumable Messages, a beta feature of the Claude API (header `resumption-2026-10-08`), let one assistant turn span several requests through a resumption token. Keep resuming while `stop_details.resumption` has the type `available`, and stop once no `available` token is there. Don't assume the field exists: when a response stops with a reason like `end_turn` or `tool_use`, `resumption` is missing from `stop_details` entirely. In Python, with `response` as the final message of a request:

```python
resumption = None
if details := response.stop_details:
    match details.type:
        case "max_tokens" | "server_timeout" | "pause_turn":
            resumption = details.resumption

keep_going = bool(resumption and resumption.type == "available")
```

Once `keep_going` is false, move on to checking `stop_reason`.